A release job at Oleg's company sat unfinished for an hour because it was waiting for someone's approval, and the client he wrote never showed the question. The job runs on a Model Context Protocol server using MCP Tasks, the extension for long-running operations, which has a status for this pause: `input_required`.

When `tasks/get` returns that status, the response includes an `inputRequests` map holding what the server needs, such as an elicitation (a request for user input like a confirmation). Oleg's client has three steps to take. It reads the `inputRequests` map, presents the requests to the user or the model, and submits the responses through `tasks/update`. Because `input_required` is not a terminal status, the client keeps tracking the task until it reports `completed`, `failed`, or `cancelled`.